**Three tracks between 08:00 and 20:00**

Three sessions shared a 10:30 start: "What's new in Claude Code" on the main stage, "Memory and dreaming for self-learning agents" on the breakout stage, and the workshop "Picking the right model". That parallel layout of main stage, breakout stage and workshops carried a single-day program in which many sessions were labeled for presentation in Japanese. Check-in and breakfast opened the schedule at 08:00, and an evening reception from 18:00 to 20:00 ended it. This was the agenda for Anthropic's Code with Claude event in Tokyo.